An authentication error greets a trail-map publisher's developer when she runs `ant` on an old desktop. She exported her Google Cloud project and workspace beforehand, and the same variables work on her newer laptop.

The CLI version is the thing to check. The `ant` CLI can call Claude Models on Google Cloud (Anthropic managed), the Claude API reached through a Google Cloud project, in place of an SDK, but it should be installed or updated to the latest version. A version without support for the offering ignores the `ANTHROPIC_GOOGLE_CLOUD_*` variables, such as `ANTHROPIC_GOOGLE_CLOUD_PROJECT`.

Such a version then does one of two things. It fails with an authentication error, which matches what she saw, or it sends the request to the Claude API with any other credential she has set up. In that second case, an answer can come back even though the request never went through her project.